# Reply to a customer: models, platforms and resuming the next day

*You asked whether Resumable Messages work with Claude Opus 5.6 on Microsoft Foundry, and whether a paused manuscript can wait until the following afternoon.*

Resumable Messages let a long response pause and then finish in a later request, using a resumption token. They are in beta on select models, and requests need the `resumption-2026-10-08` header. The rule for the Claude API is Claude Opus 4.8 plus Claude 5 and later models, but a cloud platform might support fewer.

**Your platform.** The answer depends on who hosts the model. Microsoft Foundry hosted on Anthropic has the same Messages API list as the Claude API and Claude Models on Google Cloud (Anthropic managed and Google managed). That list is Claude Fable 5.2, 5.1 and 5; Claude Mythos 5.2, 5.1 and 5; Claude Opus 5.6, 5.5, 5 and 4.8; Claude Sonnet 5.6, 5.5 and 5; and Claude Haiku 5.5. Claude Opus 5.6 is covered there.

Microsoft Foundry hosted on Azure has a shorter list: Claude Opus 5.5, 5 and 4.8; Claude Sonnet 5.6, 5.5 and 5; and Claude Haiku 5.5. Claude Opus 5.6 isn't on it.

**Your schedule.** A token lasts 24 hours. A turn that pauses at 9 a.m. on Monday can't be resumed with that token on Tuesday afternoon, while one that pauses on Monday evening is still inside the window. To resume later, store four things together: the request, the complete blocks, the last token and, if there is one, the latest `container` ID.